Access to AWS, GCP, and Azure without stored keys is one claim in the Claude marketplace listing for Control Plane: workloads go through the user's registered cloud accounts instead. Two further abilities appear beside it. A user who wants a service can install it from the Template Catalog, and a user who wants the setup in Terraform can export it with the Control Plane plugin.